**Threads, processes and the connection pool in the Anthropic Ruby SDK**

A Ruby program can work in parallel by starting threads, which share one process, or by forking, which copies the process. The Anthropic Ruby SDK treats these two cases differently.

With threads, the rule is simple: an `Anthropic::Client` instance is threadsafe, so several threads may call the Claude API through the same object.

```ruby
anthropic = Anthropic::Client.new

threads = ["Define a tide", "Define a delta"].map do |prompt|
  Thread.new do
    anthropic.messages.create(
      max_tokens: 1024,
      messages: [{role: "user", content: prompt}],
      model: Anthropic::Model::CLAUDE_OPUS_5_6
    )
  end
end

messages = threads.map(&:value)
```

With forks, the guarantee is conditional. The client is fork-safe only at moments when none of its HTTP requests is in flight. Forking after `threads.map(&:value)` returns meets that condition in this program, and forking while either thread is still waiting for Claude does not.

The thread guarantee belongs to the client alone. Unless otherwise specified, the SDK's other classes put no locks around the data structures that they hold.

Underneath each client sits a connection pool, a set of HTTP connections that requests check out. Every client instance owns a separate pool, and the default size is 99. For that reason, most applications should construct the client a single time and keep using it.

A pool can run dry. Once every connection is checked out, a further request waits until one becomes available. The wait is charged to the request: time in the queue counts toward its timeout. If a request has a 20-second `timeout` and queues for 15 seconds, 5 seconds remain for the call itself.